**Q: I've been tinkering with my Claude Code status line script all weekend. Two wishes: I'd like it to know when I'm in a git worktree, and I'd like it to update on a timer. Possible?**

Both are covered. For the first, the JSON input that Claude Code gives the status line includes `workspace.git_worktree`, which is set whenever the current directory is inside a linked git worktree. The changelog lists this field as added under both version 2.1.97 and version 2.1.98. For the second, version 2.1.97 added the `refreshInterval` status line setting, which re-runs the status line command every N seconds.